**Which Claude Tag API errors trace back to read-only credentials in a Bundle? I want one runbook entry that covers them.**

There are two in the Claude Tag API (beta, Claude Enterprise organizations only), with different statuses.

* `credential_read_only` (`400`) appears when you try to update or delete a read-only credential. The API won't make that change, so make it in claude.ai.
* `credential_host_in_use` (`409`) appears when your request's `allowed_hosts` covers a host that a read-only credential in the same Bundle also covers. Either drop that host from your request, or remove the host from the read-only credential in claude.ai. That credential's ID is in `error.details.credential_id`.

In both cases, any change to the read-only credential itself happens in claude.ai.